To rerun a Claude app's eval later, a team keeps the inputs, the runner, the grader and the artifacts in `.claude/hillclimb/<flow>/` in its repository. The transcripts from past runs, kept in `traces/`, are excluded by default. That combination, everything except the transcripts, is what the `/claude-api build-eval` workflow lists first and marks as recommended under the name "Commit the eval".